**Getting answers from logs without writing the query yourself**

Someone who wants to see every failed login for the auth service over the past 24 hours can put the question to Claude Code in ordinary words. Ask it to write the query, run it, and say what stands out, and one prompt covers all three steps. Claude Code has to be able to reach the data, though. That access comes from adding the log store or data warehouse as either an MCP server or a claude.ai connector.